A hierarchical, or supervisory, multi-agent system uses a central controller called the supervisor agent to coordinate role-specific agents. As Anthropic's guide "Building Effective AI Agents" describes it, the supervisor analyzes incoming requests, routes them to the appropriate specialists and synthesizes their responses. The individual specialists, known as subagents, are treated as tools, and the supervisor uses a tool-calling model to decide which agent tools to invoke.